`drop_block` is the value in one of two one-time recoveries from the Claude API 400 `Invalid signature in thinking block`, an error caused by replaying edited history with thinking blocks:

```
prefix_mismatch_behavior: "drop_block"
```

It works only with thinking on, which excludes Claude Sonnet 5.5 in `between_tools` mode, that model's way of turning thinking off. The other recovery removes the thinking block that the error names plus each thinking block after it, keeping text and tool calls. That removal extends to all thinking blocks if the history has `role: "system"` messages or two same-role messages in a row.